Boto3's `invoke_model`, on a `bedrock-runtime` client for Amazon Bedrock, uses JSON in both directions. The `body` argument is a string produced by `json.dumps(...)`, and the reply's `body` is read and parsed with `json.loads`. Claude's output is under the `content` key of the parsed result.

```python
bedrock = boto3.client(service_name="bedrock-runtime")
body = json.dumps(
    {
        "max_tokens": 256,
        "messages": [{"role": "user", "content": "Hello, world"}],
        "anthropic_version": "bedrock-2023-05-31",
    }
)
response = bedrock.invoke_model(body=body, modelId="global.anthropic.claude-opus-5-6")

response_body = json.loads(response.get("body").read())
print(response_body.get("content"))
```

Claude Opus 5.6, a Covered Model, has a data retention requirement to meet beforehand.